# Three wrong assumptions about the `checkout` hook in Claude Code self-hosted environments

The `checkout` hook is a script that a self-hosted runner executes instead of its own clone and fetch. Self-hosted environments, which run Claude Code cloud sessions on your infrastructure, are in public beta on Team and Enterprise plans.

**"It is one of the Claude Code hooks."** It belongs to a separate family called lifecycle hooks. These execute on the runner and surround the session, while Claude Code hooks execute inside the session.

**"The ref is always a branch name, and the URL is the original one."** `CLAUDE_RUNNER_REPO_REF` holds the revision as the session requested it. That can be a branch, a tag, a commit SHA, or a full reference name like `refs/heads/<branch>` or `refs/pull/<number>/head`. It is empty when the session wants the repository's default branch. A script that only handles branch names misses the other forms. `CLAUDE_RUNNER_REPO_URL` is the address to clone after `--git-host-rewrite` and `--git-ssh-rewrite` have been applied, if the runner uses them. The destination is `CLAUDE_RUNNER_CHECKOUT_PATH`, an absolute path.

**"Any directory of files will pass."** When the hook returns, the runner verifies that `CLAUDE_RUNNER_CHECKOUT_PATH` contains a `.git`. An unpacked tarball or a Perforce tree does not have one. To skip the check, set `CLAUDE_RUNNER_SKIP_GIT_VERIFY=1` in the runner's environment. Skipping it does not restore git-based flows: creating the working branch and pushing results both need a git checkout. For a non-git tree, export the session's outcomes with a `post-session` hook, another lifecycle hook.